**Refreshing the Claude app's push token**

Push notifications from a Claude Code Remote Control session aren't reaching your phone, and `/config` in the terminal displays a warning. Launching the Claude app on the phone gives it the chance to refresh its push token, which is the remedy in this case. Expect the warning to go away at the next Remote Control connection. The `/config` message that calls for this step reads **No mobile registered**.